**Getting the real bill for a whole Managed Agents session**

What did the entire run cost, whether it was a solo agent or an orchestrator with workers? A single lookup answers that without multiplying token counts by prices or maintaining per-model rates. The session object holds the total, priced server-side at public list rates, in its own `usage.list_cost` field. With the Python SDK's beta API it is read like this:

```python
list_cost = client.beta.sessions.retrieve(session_id, betas=BETAS).usage.list_cost
dollars = float(list_cost.amount) / 100  # amount is in cents
```